`--variant` is the option of `onboard.py` that selects the board in the m5-onboard skill, part of the cwc-makers plugin for M5Stack devices. It defaults to `--variant cardputer-adv`. The skill tells Claude to go with that default when the user says nothing about the model. When the user names another board, such as Core2, CoreS3, Basic or Fire, Claude is told to pass the matching `--variant` explicitly, because the default will not apply.